Keeping protected health information (PHI) out of Enterprise Frontier Safeguards (EFS) on Claude Platform calls for a second organization that handles PHI-free customer traffic. EFS setup and customer onboarding both take place there, after the terms are accepted. There are two ways to obtain it. Your Anthropic account team is the route when no organization for customer use is on offer in the portal; when one is offered, create or link it in the Verification Portal.